The computer use tool gives Claude control of a desktop environment by three means: screenshots, the mouse and the keyboard. Its counterpart on Claude Platform, the browser use tool, has webpages as its target. With that tool Claude navigates, reads and interacts with pages in your own browser environment. The environment that a task runs in, desktop or browser, separates the two tools.